In a repository where Claude looks at code only when asked, Joanna is working through a long-running migration. She pushes several times a day and has been typing the same request comment after each push.

Claude Code Review can subscribe a single pull request to a review on each push, which suits a repository whose **Review runs** setting is **Manual (@claude review)**. Joanna comments once on her pull request:

```
@claude review always
```

This requests a review and subscribes that pull request to reviews on subsequent pushes. The subscription covers only that one pull request, and she can set it up from GitHub without an admin.

The subscription works only on a pull request that isn't a draft and isn't from a fork. For those, `@claude review` still requests a review, given write access. Reviews that developers request are billed to the organization.